Xuedong Huang, Zoom's Chief Technology Officer, outlined in Anthropic's case study where Zoom planned to take AI Companion, its AI assistant, with a focus on cross-cultural communication. He said: "We're exploring ways to use Claude to break down language barriers in global meetings and automatically generate culturally nuanced communications. Our goal is to make Zoom an AI-first productivity hub that adapts to each user's unique needs."